A front-end engineer who knows Mantine and TypeScript wants to contribute to the browser tool people use to inspect MCP servers. He worries that his interface work would sit on mock data for months before touching anything real.

The Inspector V2 Working Group, part of the Model Context Protocol community, plans otherwise. Its charter sets the end of Q1 as the target for completing the Web Inspector UI, the browser-based inspector built on Mantine and TypeScript. By that date the UI should consist of "dumb" components wired to real MCP and Inspector Core interfaces, where Inspector Core is the shared code behind every Inspector front-end. Merging Inspector Core to `v2/main` and running it end-to-end with the Web UI is a later milestone, due at the end of Q2. He can ask where to help in `#inspector-v2-wg` on the MCP Discord.